**Q: I keep going back and forth on this one. A Claude Code plugin skill can have both an examples/ folder and a scripts/ folder, and both can hold code. What's the difference?**

The skill-development skill in Anthropic's plugin-dev plugin separates them by purpose. The examples/ directory holds working code examples that users can copy and adapt directly: complete, runnable scripts, configuration files, template files, and real-world usage examples. The scripts/ directory holds utility scripts: validation tools, testing helpers, parsing utilities, and automation scripts. Files in scripts/ should be executable and documented. A configuration file meant for users to adapt would go in examples/, while a validation tool would go in scripts/.